**Registration and allowlisting requirements by Microsoft 365 connector**

The remote Microsoft 365 connector, hosted by Anthropic for Claude Desktop on third-party inference, has three prerequisites: one desktop client app registration owned by the organization, tenant consent to Anthropic's connector app, and allowlisting with Anthropic. Allowlisting takes two to three business days. The local connector, built into the desktop app, needs one dedicated public client app that the organization owns and requires no allowlisting with Anthropic.